**"Receiving end does not exist"**

"Receiving end does not exist" is an error in Claude Code's Chrome integration. Its cause is that the service worker of the Claude in Chrome extension went idle. To fix it, run the command below at the Claude Code prompt and select "Reconnect extension" in the menu:

```text
/chrome
```

Before Claude Code v2.1.290, that option didn't restart a failed connection, so an earlier version may need an update.